**Twelve sample lookups, zero delivered**

A materials lab's assistant looks up test samples through a custom tool. The developer collects results for a few seconds and posts them together. Once, a single refused result left twelve agents without their data.

The agents are threads of a workflow run, the background multi-agent job in Claude Managed Agents (beta). When the server refuses one event, it refuses the whole request, and a result for a thread that the server has already archived can return 400. Each tool result therefore belongs in a request of its own. In Python, with `pending` as the app's list of call IDs and result text:

```python
for call_id, text in pending:
    try:
        client.beta.sessions.events.send(
            session_id,
            events=[{
                "type": "user.custom_tool_result",
                "custom_tool_use_id": call_id,
                "content": [{"type": "text", "text": text}],
            }],
        )
    except anthropic.BadRequestError as error:
        print(f"Refused: {error.message}")
```

The collecting delay should go too, since calls are best answered as they arrive.